**An unset `desktopHome` where only Code is on**

`desktopHome` is the setting behind Unified Claude in third-party (3P) deployments of Claude Desktop. Version 5.1231.0 (2026-11-10) changed what happens when it is unset and only Code is on. Versions 4.4212.0 to 4.23118.1 turn on Unified Claude there from 12:00 PM PT on November 10, whereas v5.1231.0 was changed to wait until 12:00 PM PT on December 17, 2026. Setting `desktopHome` to `off`, wherever the settings come from, keeps only Code.